**The two storage calls that close each pass (Python, Claude async tools)**

`add_response` and `add_results` write Claude's response and the tool results into `messages`, the conversation history. For a Messages API response that contains tool calls, Anthropic's async tools example runs them as the final statements of the pass. At that point any hold, the pause on an unanswered `wait` call, is over and each call has its result. An error raised during the hold therefore cannot leave an unanswered call in the history.

```python
add_response(response.content)
add_results([*first_results, *late_results])
```